`fallback` blocks and `fallback_message` entries are two different signals in a Claude API response to a request that uses the beta `fallbacks` parameter (server-side refusal fallback). The blocks sit in `response.content` and mark switch points, one for each model that ran and declined during the turn. The entry sits in `response.usage.iterations` and is the served-by signal. Sticky turns carry no `fallback` block, which leaves `usage.iterations` as the only one of the two that covers them. In TypeScript:

```typescript
const switchPoints = response.content.filter((block) => block.type === "fallback");
const fallbackRan = (response.usage.iterations ?? []).some(
  (entry) => entry.type === "fallback_message",
);
```